**I'm poking around the Claude API's beta org analytics usage endpoint for the first time. I assumed every row would always come back with all its dimension values filled in, whatever I group by. Is that how it works?**

No. For the beta endpoint `GET /v1/organizations/analytics/usage`, which reports token usage across a date range broken out by dimension, the dimension values of a usage row sit in the `BetaAnalyticsUsageGroup` object. Each of those values is null unless its dimension is in `group_by[]`. A dimension that you leave out of `group_by[]` therefore shows up as null in the row's group object. To have a row broken out by a particular dimension, include that dimension in `group_by[]`.